Which secret goes where? An engineer at a language-flashcard startup holds two of them: the encryption key that the self-hosted Claude Managed Agents server used when the database backup was taken, and the one that replaced it two weeks later. He is about to start the old server on the restored database.

Because the encryption key was rotated after the backup, the server needs both, placed in its Secret or its `.env` file:

* `CMA_STORE__CREDENTIALS_ENCRYPTION_KEY` gets the newest key.
* `CMA_STORE__CREDENTIALS_ENCRYPTION_KEYS_RETIRING` gets the key that the server had at the time of the backup.

Putting only the older key back is not the procedure, even though the data is older. The newest key stays in the main variable and the backup-time key goes in the retiring one. A deployment with no rotation since the backup doesn't need this two-key setup.